# How to add MCP Apps support to an MCP client

MCP Apps are interactive HTML interfaces, such as forms and dashboards, that a Model Context Protocol (MCP) server returns and a host renders in the chat. The feature is an extension to the core MCP specification, and for that reason host support varies by client. A developer who is building an MCP client and wants it to support MCP Apps has two options.

**1. Use a framework.**

- Add the `@mcp-ui/client` package to the host application.
- Use its React components, which render MCP Apps views and let the host interact with them.
- Consult the MCP-UI documentation at mcpui.dev for usage details.

**2. Build on AppBridge.**

- Use the App Bridge module that ships in the MCP Apps SDK.
- Let the module take on four jobs: rendering apps in sandboxed iframes, message passing, tool call proxying and security policy enforcement.
- Study the `basic-host` example in the `examples` directory of the modelcontextprotocol/ext-apps GitHub repository, which shows how to integrate App Bridge.

The two routes differ in what they hand to the client developer. The `@mcp-ui/client` package delivers React components for app views, while App Bridge delivers a module that manages the iframe, the messages, the forwarded tool calls and the security policy. Implementation details are in the MCP Apps API documentation at apps.extensions.modelcontextprotocol.io/api/. Developers who want to know which existing clients already support MCP Apps can check the MCP client matrix.